**Which ID links my reply to a custom tool call in Managed Agents? I'm looking at an `agent.custom_tool_use` event in TypeScript and don't know what to send back.**

Use the event's own `id`. A custom tool is one your client executes: in Managed Agents (beta), your function receives `event.name` and `event.input`, runs the tool and returns text. Once you've checked that `event.evaluated_permission` is `"allow"`, send a `user.custom_tool_result` with `custom_tool_use_id` set to `event.id`:

```typescript
const result = await callTool(event.name, event.input); // you write callTool()
await client.beta.sessions.events.send(session.id, {
  events: [{
    type: "user.custom_tool_result",
    custom_tool_use_id: event.id,
    content: [{ type: "text", text: result }],
  }],
});
```

Python uses the same keys, with `call_tool(event.name, event.input)`. The server can refuse a late answer with a 400, so catch that around the send.